**`destination_id` in Test a Telemetry Destination**

`destination_id` is the only path parameter of the Claude API's beta Test a Telemetry Destination endpoint. It is a string that holds the ID of the telemetry destination to test, and such IDs start with `tdst_`. The value replaces the placeholder in the route:

```
POST /v1/organizations/telemetry_destinations/{destination_id}/test
```